**Q: First day with this stack. I've installed `anthropic[vertex]` in Python, but what do I import, and where do my credentials get passed in?**

Import `AnthropicVertex` and construct it with `project_id` and `region`. The example below passes no credentials, because the client authenticates to Claude Models on Google Cloud (Google managed) with Application Default Credentials. You might need `gcloud auth application-default login` to set those up.

```python
from anthropic import AnthropicVertex

client = AnthropicVertex(project_id="MY_PROJECT_ID", region="global")

message = client.messages.create(
    model="claude-opus-5-6",
    max_tokens=1024,
    messages=[{"role": "user", "content": "Hey Claude!"}],
)
print(message)
```

Setting `region="global"` selects the global endpoint. Replace `MY_PROJECT_ID` with your Google Cloud project ID. Because the call targets Claude Opus 5.6, the project needs data sharing turned on or zero data retention approved for that model. Without one of those, you get a 403 error.